**Roles intact, key enabled, yet writes stopped after an org-wide AWS change. Ideas?**

*Our cloud platform team rolled out a new organization-level policy last week. Since then nothing new shows up under `slab/` in our EFS bucket.*

Check whether that AWS organization policy now keeps Anthropic out. For a customer-owned Amazon S3 bucket in Enterprise Frontier Safeguards (beta), the fix is to add Anthropic's AWS account to the policy.

Your outage has already lasted well over an hour, so also tell your Anthropic account team at once, and again when the bucket works. After the bucket is restored, Anthropic has to run a recovery that isn't guaranteed to succeed. To confirm the fix, send requests and watch for new objects under `slab/` or `safeguards-data/slab/`.